`device:update:zdm_device_assignment:admin` is the only Zoom granular OAuth scope listed for changing a device association, according to the Devices table of the scopes reference in the Zoom plugin for Claude. Two group endpoints in that table have a pair of scopes each. "Get ZDM group info" has `device:read:list_groups:admin` and `device:read:list_groups:master`, and "Assign a device to a group" has `device:write:group:admin` and `device:write:group:master`.